To test text extraction for a car-repair shop's record system, a developer has been encoding each scanned work order by hand and pasting the huge resulting string into a request. The terminal scrolls for pages.

The `ant` CLI can send the PDF to the Claude Messages API straight from disk. An `@` file reference, a quoted path prefixed with `@`, works inside a structured flag value such as `--message`. Put it in the `data` field of a document block, followed by a text block with the instruction:

```bash
ant messages create \
  --model claude-opus-5-6 \
  --max-tokens 1024 \
  --message '{role: user, content: [
    {type: document, source: {type: base64, media_type: application/pdf, data: "@./scan.pdf"}},
    {type: text, text: "Extract the text from this scanned document."}
  ]}'
```

The CLI detects the file type and base64-encodes binary files automatically, so the manual encoding step goes away.